**Where do I find tokens, cost and run time for a Managed Agents session on Amazon Bedrock? I only see seconds under `stats`.**

Tokens and cost are in a different object, `usage`. In the example response of the beta Get Session (Amazon Bedrock) endpoint, `stats` holds just `active_seconds` and `duration_seconds`, while `usage` reports:

- `input_tokens`, `output_tokens` and `cache_read_input_tokens`
- `cache_creation`, split into `ephemeral_1h_input_tokens` and `ephemeral_5m_input_tokens`
- `list_cost`, with an `amount` and a `currency` such as `USD`
- `server_tool_use`, counting `web_fetch_requests` and `web_search_requests`
- `active_seconds`

Watch two details when parsing. The `list_cost.amount` value is a string (`"2500"` in the example), not a number. Also, `active_seconds` appears in both objects, whereas the example shows `duration_seconds` only under `stats`.